# Troubleshooting Claude Desktop v4.29.0 in third-party deployments

These entries cover behavior that Claude Desktop v4.29.0 (2026-10-27) introduced for third-party (3P) deployments.

**A Chat, Cowork or Code session will not start.** The release stopped sessions from starting while Claude's provider connection settings are missing, invalid or not yet fetched from the organization's server, and Claude reports this at once. If the configuration was fetched but holds no connection settings that Claude can use, the "Configuration sync issue" banner says to contact your administrator. Its "Copy report for IT" option arrived in the same release.

**The Microsoft 365 connector asks for sign-in again.** One new sign-in after this update is expected for connected users. The connector began keeping each saved sign-in per `tenantId`, `clientId`, `azureCloud` and `continuousAccessEvaluation`. On Windows, where `microsoftAuthDefaultAccount` is `enabled`, the account picker appears from then on.

**Tool calls are blocked on a Windows PC without Git for Windows.** Look for a `PreToolUse` or `PermissionRequest` hook with `"shell": "powershell"`. When such a hook fails on such a PC, v4.29.0 made it block the call, unless the hook sets `args` or `"onFailure": "continue"`. If the hook was written for Bash:

1. Remove `shell`.
2. Add `"onFailure": "block"` so that it keeps blocking.
3. Install Git.
4. Reopen Claude.

**A token warning has appeared.** The organization set a limit with `inferenceMaxTokensPerWindow` and `inferenceTokenWindowHours`, and you have used 75% of it, or the percent from 1 to 100 set in `inferenceTokenWarningPercent`. The warning shows in Cowork, Chat and Code. Once it reads "Token limit reached", you are at the limit and it cannot be closed.